`platform.claude.com/settings/workspaces/new` is the Create workspace page in the Claude Console. It opens when you click **Create workspace** on the Workspaces page at `platform.claude.com/settings/workspaces`. The page takes a name for the new Claude Platform workspace and a color for visual identification, and a second click on **Create workspace** finalizes it. Only organization admins are able to create workspaces.